**Draft pull requests versus issue and merge request comments in Claude Tag**

A team that wants Claude's changes delivered as draft pull requests gets that from Claude Tag on GitHub, where the Claude GitHub App is the author. A team whose results come back as managed issues and as comments on merge requests, all made by API call, is using Claude Tag's GitLab connector, which is API-only and fails at pushing to a project over HTTPS.